**Decision guide: which part of a beta Messages API response answers the question?**

A response from the beta Messages API (`POST /v1/messages`) reports different events in different places. Match the question to the field before writing logging or monitoring code.

**"Did a fallback model serve this response?"** Look in `usage.iterations` for a `fallback_message` entry. Searching `content` for a `fallback` block gives the wrong answer, since that block shows up only when a preceding model ran in this turn and declined.

**"Were context management strategies applied to this request?"** Read the top-level `context_management` field. Its type is `BetaContextManagementResponse` or `null`, and it holds information on the strategies applied during the request. The `applied_edits` list inside it names each edit, such as `clear_tool_uses_20250919`, which reports `cleared_tool_uses` and `cleared_input_tokens`.

**"Which tools did an MCP server report?"** Find the content block of `type: "mcp_tool_listing"`. It holds the listing that the server fetched from the MCP server named in `mcp_server_name` while it produced the response. Its `tools` entries each have `name` and `input_schema`, and `description` may be absent. The assistant message containing it should be resent unchanged, block included, so that later requests reuse the listing.

**"Which tools were withdrawn in messages that have been summarized?"** Under the compact-2026-09-04 beta, check the `compaction` block's `tool_changes` for `tool_removal` entries. `tool_changes` is absent when the summarized messages held no tool block or the server did not record the changes, so its absence does not prove that nothing changed.